# Comparing three kinds of appendix citation in the earnings-preview-single skill

The S&P Global plugin in Anthropic's `financial-services` GitHub repository includes a skill named `earnings-preview-single`, which generates an HTML equity research preview. Its only permitted data sources are two MCP connections, S&P Global (`kfinance`) and Kensho Grounding (`search`). The report's appendix has a "Source & Derivation" column, and what belongs there depends on the type of claim.

| Type of claim | Covers | What the row must contain |
|---|---|---|
| Calculated value | Margins, growth rates, P/E, returns, year-over-year changes | The full formula, with each component an `<a href="#ref-N">` link to its raw-data row |
| Transcript claim | Quotes, management commentary, guidance | The verbatim sentence, the transcript's full name and the `key_dev_id` used to fetch it |
| Kensho Grounding result | News, analyst ratings, consensus estimates | The key finding or excerpt, a clickable URL and the query used |

Calculated values point inward, to other appendix rows, so that readers can click through to every input. Plain-text numbers in a formula are not allowed.

Transcript claims rest on exact wording and an identifier:

```
"[verbatim quote]" — [Speaker], [Title]. Source: [Q# FY#### Earnings Call Transcript] (key_dev_id: [ID])
```

Kensho results point outward, to the original publication:

```html
"[finding/excerpt]" — <a href="[URL]" target="_blank">[Source Title or Publication]</a>. Query: search("[query used]")
```

The link is mandatory and must be the one that the Kensho `search` tool returned. When a result comes back without one, the row says "Source URL not available" and keeps the query.

Charts are held to a matching standard of evidence: each must be populated with actual MCP data, and fabricating chart values is prohibited.